To save time, a civil engineer pastes the same two sentences about AI assistance at the bottom of every report, whether Claude edited the wording or helped analyze data.

Those sentences are meant to be an AI diligence statement, a disclosure of AI's role paired with accountability for the output. Reuse is fine for the structure, but the content should be particular to each project. A generic, copy-pasted statement that doesn't describe the real process provides very little value. The right approach is a template with blanks, along these lines:

```
What AI did:
What I reviewed:
What I changed:
```

For each report, the engineer fills in the details of that job. The layout stays consistent from one deliverable to the next, while the answers differ because the work differed.